**Preserving denials for human readers in openshell-policy**

Denied network decisions are easy to lose in NVIDIA OpenShell: the gateway keeps them in an in-memory buffer that disappears when the gateway restarts or the sandbox is deleted, and an agent's other traffic can displace them. So that people can still read them, the openshell-policy reference in anthropics/claude-quickstarts saves each denial, unparsed, with session, profile and agent. Readers should treat the text as partly written by the agent. It never serves as evidence, since `promote` and `shrink` cannot read it outside `state/ocsf`. OpenShell logs no filesystem denials, so none appear. The files live at `state/denied/<profile>/<session>.jsonl`.